"Managed settings were not approved; exiting without applying them." is what Claude Code prints when an organization's server-managed settings include some that need the user's approval and the user declines the security approval dialog. Claude Code then exits. A declined dialog isn't remembered, so it appears again at the next start, and approving it continues under the organization's settings. A user unsure about a listed setting should ask whoever maintains the managed settings before approving.